**When a sent event does not come back on a Managed Agents stream**

A Claude Managed Agents client that waits to see its own events reflected on the session stream will wait in vain in two cases. One is interrupting a session that is paused at its budget: the server accepts that `user.interrupt`, ignores it and never shows it. The other is answering a tool call that has already closed, where the `user.tool_confirmation` gets no echo. Outside those cases both types are echoed, as are `user.message`, `user.tool_result`, `user.custom_tool_result` and `user.define_outcome`.